**Can I go back and tweak an earlier message in the array before my next Claude Fable 5.1 request, or is that off limits?**

Leave it as it is. The conversation history you send to Claude Fable 5.1 should be append-only: new messages go on the end, and earlier turns are resent unchanged. Deleting or rewriting an earlier entry is an edit that invalidates the thinking blocks that came after it. Append-only history is the fix in two situations: when requests fail with `bound to a different conversation`, and when your harness, the code that runs the conversation loop, edits earlier turns between requests. In an agent loop, send each assistant turn back exactly as it was returned.